Asking Claude about one particular page of an uploaded PDF raises a question whenever the printed numbering and the viewer's numbering disagree. Go with the viewer. For example, a table on a page printed as 40 might appear as page 46 in the PDF viewer, and the request to Claude should then say page 46, since the viewer's page number is the one to cite.